Buffering a response works for ordinary API calls, but it fails on a response that stays open. The server-sent events feed of a Claude Managed Agents session is such a response. With the buffered PSR-18 client that PHP uses by default, the call that opens this feed does not come back, and the lines after it never execute. The remedy in the PHP SDK's beta sessions API is to give `streamStream()` a streaming Guzzle transporter and leave other calls on the default client.

```php
$stream = $client->beta->sessions->events->streamStream(
    $session->id,
    requestOptions: ['transporter' => new GuzzleHttp\Client(['stream' => true])],
);
```